The `purview_sensitivity_labels` values in a Compliance API `claude_file_text_extracted` activity come from unsigned text inside the file. For that reason the Microsoft Purview labels they report are a signal to alert on, not proof of how the file is classified. The reverse inference also fails: having no such record does not mean a file is unlabeled, because the labels of some files are not read.